An engineer at an airline is building a small web form through which team leads publish Claude add-ons, and needs to decide which inputs the form collects and how the backend sends them.

The Plugins API for Claude Enterprise organizations creates a plugin with `POST /v1/organizations/plugins` (scope `write:plugins`). Its body is `multipart/form-data` and has three fields:

- `files[]` holds either one `.zip` or `.plugin` archive, or one part for each file, named with the file's path within the plugin.
- `marketplace_id` is optional and must point to an organization-owned `manual` marketplace. When it is omitted, the plugin goes to the library marketplace, which is created on first use.
- `release_notes` is optional and allows up to 5,000 characters. The text appears in claude.ai's version history and is returned on the version.

A file picker, a marketplace selector and a notes box therefore cover the form.